**Does the fallback model see the first model's reasoning?**

*When Claude declines and a fallback takes over, does it continue from the thinking already done? And if it can't, do I get an error or pay for those blocks?*

It answers without that reasoning. None of the permitted fallback models, the ones allowed to take over a given model's refused request, can read the thinking produced by the model that declined. If Claude Opus 5 refuses and Claude Opus 4.8 takes the request, for instance, Opus 4.8 answers without Opus 5's thinking. Unreadable blocks cause no trouble in the request itself: the Claude API drops any thinking block that the model can't read, raises no error over it, and doesn't bill you for it.